Code with Claude, the developer event series hosted by Anthropic, is designed for people who are building with AI, specifically software developers, engineers, and technical leaders. According to Anthropic, attendees will find sessions tailored to their level, whether they are just getting started with Claude or are already experienced builders.